`deletion_protection`, the Anthropic Terraform provider argument that blocks destroying or replacing a resource, is read from Terraform state. Two consequences follow. First, a single apply can't both turn protection off and destroy the resource. Second, deleting the resource block from the configuration leaves protection in force. That second behavior sets it apart from Terraform's `lifecycle { prevent_destroy = true }`, which doesn't keep holding once the block is deleted.